**Q: We review everything in git. Is there a config-as-files workflow for Claude Managed Agents?**

The `ant` CLI provides one. Its `ant apply` command keeps agents, environments and skills for Claude Managed Agents (beta) as version-controlled files and syncs them. It uses a file named `claude-lock.json`, where an agent's ID is recorded so that each run can load it.

Once an agent is managed this way, change it by editing its file and re-running the command. An update made outside the files makes the next `ant apply` refuse to run.

The same CLI can drive the API from the shell, with the `--transform` option and `@file` inlining available for that work.